**How do I turn off automatic updates for Claude Desktop across our fleet? It's a third-party deployment.**

Set `disableAutoUpdates` to `true`. In a third-party (3P) deployment, the key goes wherever you would set `releaseChannel`, the key that picks the update channel. That means an MDM profile that sets only app-behavior keys, your bootstrap server's response, or the rest of your configuration when you have no bootstrap server and no admin console. If you manage Claude Desktop through the admin console, turn on the **Block auto-updates** switch on the **Telemetry & updates** page.

Linux is the exception. There, `disableAutoUpdates` doesn't stop updates of the standard package, which arrive through apt, so you need to turn off Anthropic's apt repository instead.